**Q: Couchbase MCP server is installed, but the connection fails. Which skill helps?**

Use `couchbase-mcp-setup`, one of the four skills in the Couchbase plugin for Claude. Its description in the Claude marketplace says that it guides a user through configuring the Couchbase MCP server in their coding agent. That server is the plugin component that connects to a live Couchbase cluster, and it runs on the user's computer. The description names your situation directly as a case for the skill: the Couchbase MCP server is installed but its connection fails. The skill also concerns the `CB_*` environment variables, meaning the variables whose names start with `CB_`.